**Q: Which env vars tell the SDK my project and workspace for Claude Models on Google Cloud (Anthropic managed)? Does the `ant` CLI need different ones?**

Both tools read the same two variables. The SDK client for Claude Models on Google Cloud (Anthropic managed), which is in beta, and the `ant` CLI pick up your Google Cloud project and your workspace from these:

```bash
export ANTHROPIC_GOOGLE_CLOUD_PROJECT="my-project-id"
export ANTHROPIC_GOOGLE_CLOUD_WORKSPACE_ID="wrkspc_01AbCdEf23GhIj"
```

The first holds your Google Cloud project ID. The second holds your workspace ID, which begins with `wrkspc_` and appears in the Claude Console under **Settings > Workspaces**. Swap in your own values for both examples. For `ant`, use the latest version, because a version without support for this offering ignores the variables.